**The drop-block probe's self-test belongs on a test key**

The self-test of the drop-block probe proves the enforced path of the preserved-thinking check, which rejects or drops `thinking` blocks whose conversation was edited. It should be run with a test key and never against production traffic. The script is first-party only, and it sends three short billed requests: one that mints a thinking block and two replays. With `--mode error`, the expected result is the 400:

```text
python3 shared/preserved-thinking-migration/drop_block_probe.py --self-test --model <the target model id> --yes --mode error
```